**Q: I thought prompt injection only came through tool results. My app forwards third-party messages into a Claude Managed Agents session as user messages. Is that path safe?**

That path carries risk too. In Claude Managed Agents (beta, header `managed-agents-2026-04-01`), including sessions with async tools where the agent calls tools from scripts, outside text can reach the agent in a `user.message` event, such as a message that your application relays. When you forward text like that, state where it came from, for example by noting that a customer wrote it. Labeling lowers the risk without removing it. The `auto` permission policy can still treat the relayed text as your instruction.